Three days is the minimum lifetime at which a Claude Developer API key earns an advance warning. Create a key in the Claude Console that lasts that long or longer, and you, as its creator, hear from Anthropic ahead of the end date. A shorter key, such as one on the 1 day preset, doesn't qualify. The warning takes the form of an email sent before the key expires.